**Finding a user's memory setting change in the Compliance API feed**

When someone changes their personal memory setting for a single organization, the Compliance API's activity list (`GET /v1/compliance/activities`) reports it within a `claude_user_settings_updated` activity naming that organization. Two cautions apply when reading it. First, an absent or null value should not be read as "off": the user's stored settings leave the matter undecided and the default takes effect. Second, the user's choice is not the final word, because organization settings can keep memory off regardless. The `updates` entry for this change is the `EnabledSaffron` object, for the setting `enabled_saffron`.